An MCP task in Claude Code is a long job that a Model Context Protocol (MCP) server carries out on its own side, using the MCP tasks extension. A report export and a build are typical examples. MCP is the open source standard through which Claude Code connects to external tools, databases and APIs, and an MCP server is what exposes those tools. The feature has a minimum version: MCP tasks need Claude Code v2.1.304 or later. Further conditions on the session and the server decide whether a particular tool call becomes a task.